**We already record `model` from every response and it always matches what we asked for. Can I stop worrying about substitution in our eval?**

Not entirely. Recording is step one for a `/claude-api build-eval` runner; step two is asserting. Compare the response's `model` with the requested one and fail the attempt loudly on any difference, apart from documented alias-to-snapshot resolution. Log that attempt in `errors.jsonl` as a served-model mismatch. A provider fallback or a capacity reroute means a different model did the work, which invalidates the comparison you are running.

Matching fields still aren't proof, because a silent fallback may not appear in any response field. Where your provider exposes usage or billing records, cross-check the eval's aggregate usage against them.